A librarian at a regional library consortium has inherited a BigQuery dataset of circulation records and wants to know which calls let her see, add, change and remove its tables. The BigQuery REST API endpoint reference in the bigquery-api skill of the bigquery plugin (anthropics/claude-tag-plugins) lists them, rooted at `https://bigquery.googleapis.com/bigquery/v2`, where `{p}` is the project, `{d}` the dataset and `{t}` the table.

On the collection path `/projects/{p}/datasets/{d}/tables`, `GET` lists the tables as lightweight summaries and accepts `maxResults` and `pageToken`, while `POST` creates a table. On the single-table path `/projects/{p}/datasets/{d}/tables/{t}`, `GET` returns full metadata, `PATCH` makes a partial update, `PUT` replaces the table definition in full and `DELETE` removes the table. Because the list gives only summaries, she calls it first and then fetches each interesting table for its details.